**Who has the authority to let a scan-failed plugin through? My role is developer, and my API call to serve it returns `400 scan_failed`.**

That decision is made in claude.ai. In a Claude Enterprise organization, two kinds of people can allow a plugin version whose content scan (the check run on newly stored versions) failed: organization owners, and members whose custom role can manage **Libraries**.

Once one of them allows it, the Plugins API can report the version's `content_scan` as `completed` with the assessment `warn`, carrying the `reason` from the failed scan. For as long as it reads that way, the version follows the `warn` rules: members can be served it, and your request to make it the served version is allowed. Read the version again to confirm before you retry.